**Q: First time running an agent team in Claude Code. When a teammate needs my permission for something, where do I respond?**

Respond in the place where the prompt shows up. A teammate's permission prompt appears either in the lead session, which is the main Claude Code session coordinating the team, or in a split-pane teammate's own pane. If you use split-pane mode, where each teammate has a pane, watch those panes as well as the lead. Another agent can't handle the prompt for you, because a message that a teammate sends with `SendMessage` can't answer a permission prompt on your behalf. Agent teams are experimental, disabled by default, and enabled with `CLAUDE_CODE_EXPERIMENTAL_AGENT_TEAMS=1`.